# Decision guide: which permission mode for a Claude Agent SDK agent?

Whether an agent built on the Claude Agent SDK asks for approval before using a tool depends on `permission_mode` (Python) or `permissionMode` (TypeScript). The option takes `"default"`, `"acceptEdits"`, `"plan"`, `"dontAsk"`, `"auto"` or `"bypassPermissions"`. The questions below sort out the first five; the last belongs only in isolated environments. An allow rule is a rule that auto-approves a tool or command, and `canUseTool` is the application's approval callback.

**Is a person using the application interactively?** Choose `"default"` and supply `canUseTool` to surface approval prompts. Calls that need approval and aren't covered by allow rules trigger the callback. If there is no callback, they are denied.

**Will the agent edit files on a dev machine, with edits you trust?** Choose `"acceptEdits"` for faster iteration, as in prototyping or work in an isolated directory. File edits and common filesystem commands (`mkdir`, `touch`, `mv`, `cp`, etc.) inside the working directories are auto-approved. Other Bash commands follow default rules.

**Should a plan come first?** Choose `"plan"` for code review or ahead of a large change. Claude explores and plans, and edits made with its file tools go to `canUseTool` even when an allow rule matches them.

**Is the agent headless, with nobody to approve calls?** Choose `"dontAsk"`. Calls that would show a permission prompt are denied, although an installed mod can still approve some of them. Most calls matching an allow rule still run.

**Should the agent act autonomously but keep safety guardrails on tool use?** Choose `"auto"`. A model classifier reviews actions such as shell commands and network requests, and allows or blocks each one it reviews.